A nurse reviewer at a health insurer spends much of each day on requests to approve a treatment in advance, reading through the clinical paperwork attached to each one. She wonders whether Claude could help pull that material together.

The `prior-auth` skill in Anthropic's Claude for Healthcare plugin addresses this job. It reviews prior authorization requests with clinical documentation synthesis, meaning that it brings the supporting clinical documents together as part of the review. The skill lives at `skills/prior-auth` and is listed for both payers and providers, so a provider organization is an intended audience as well as the insurer. Since the plugin is experimental and should not drive coverage decisions without qualified human review, she would try the skill against a test or sandbox system, and a qualified person would still review any decision.